**My Claude Sonnet 5.6 history has thinking blocks A, B, C, and D. B is huge. OK to remove just that one?**

No. On models with preserved thinking, the blocks you send must form an unbroken run. The prefix check doesn't compare thinking blocks as content, but every block after the first one you send must follow the same thinking block it followed when Claude produced it. Removing B puts C directly after A, which fails.

These selections keep the run intact:

- C and D, with the oldest left out
- A and B, with the newest left out
- none of them

A block with empty text still counts, so skipping one in the middle breaks the run as well.